# Reading the logs of a Linked billing token refresher

An on-call engineer can often classify a failed refresh from the exception alone. This guide covers `refresh_connection()` in Anthropic's Python sample, which renews a customer's OAuth tokens for Linked billing (Claude Platform OAuth, beta). A hold is a stored flag that blocks further use of a connection's refresh token.

## `RefreshOnHoldError`

The message opens with "Connection {connection_id} is on hold." and then gives the cause.

| Cause in the message | What happened |
| --- | --- |
| `Reason: lost.` or `Reason: invalid_grant.` | An earlier call left a hold |
| "A refresh got no usable answer." | The first request was lost and the resend window had closed |
| "Two refreshes got no answer." | The resend hit a transport error |
| "The second refresh failed." | The resend returned a status other than `200` |
| "The refresh returned invalid_grant." | The first response had `"error": "invalid_grant"` |
| "The refresh succeeded, but the new tokens could not be saved." | Five writes failed |

No row permits a retry, since sending the token again can end the customer's link.

The `invalid_grant` test runs ahead of the general refusal handling, so that error can't release the hold. The sample stores `replace(held, hold_reason="invalid_grant")` first.

Only the last row populates `new_tokens` on the error, which is `None` elsewhere. The sample had already tried `save_tokens()` five times with exponential backoff under the connection's lock. Store those tokens and don't refresh.

## `httpx2.HTTPStatusError`

This exception means that the first request was refused and the original tokens were restored. For a `429`, or a `503` with both `retry-after` and top-level `"type": "error"`, wait and then send again, which is logic that you write. Either status on the resend appears instead as "The second refresh failed."